**Archiving a Remote Control session may not stop it**

Away from her desk, Nadia tidies her list of Claude Code sessions. One of them is connected to her office computer and is still busy with a migration script. She assumes that filing it away will also end the work.

That assumption is unsafe, and Remote Control now says so. The Claude Code 2.1.334 release (December 1, 2026) changed Remote Control so that archiving a working, connected session from its menu asks first. The question states that the session may keep running on your computer.

The prompt was described for a session that is both working and connected, and that is archived from its menu. When Nadia sees it, she can hold off on archiving, or confirm in the knowledge that the migration script's session may continue on her office machine.